`client.messages.stream(...)` is the Python method for streaming a Messages API response, tool calls included. It goes in the spot where a tool loop sends its request, taking the place of `client.messages.create(...)`:

```python
# without streaming
client.messages.create(...)

# with streaming
client.messages.stream(...)
```

This pattern was taught in a Claude Academy lesson recorded in September 2026, with code written for Claude Sonnet 5 (`claude-sonnet-5`). Results may differ on newer models.